**Q: If agents make a team faster, why spend so much time on setup first?**

Speed is the reason the setup matters. Claude Academy's course "Building Effective Human-Agent Teams" explains that the rate of task completion tends to be higher on human-agent teams, the teams where people and AI agents work side by side. When tasks get finished at a higher rate, the cost of misalignment and error goes up too.

That is why the course calls setting the stage for success critical. In practice, setting the stage means establishing clear roles, a written north star (the goal the team works toward), the right information access, and trust.